**Briefing: the reference files behind business-pulse**

In the GitHub repository anthropics/knowledge-work-plugins, the file `small-business/skills/business-pulse/SKILL.md` defines business-pulse, the skill in Anthropic's small-business plugin that produces a one-page business snapshot called a pulse. Much of its detail is kept in five reference files.

- `reference/data_sources.md` gives the exact mapping from each connector tool to the metric it supplies, along with fallbacks.
- `reference/thresholds.md` sets the cutoffs for the 🟢/🟡/🔴 (green, yellow, red) statuses. These cutoffs can be tuned per owner.
- `reference/output_template.md` fixes the exact markdown structure of the pulse, and the skill's instruction about it is "do not deviate."
- `reference/gotchas.md` records known failure modes: QuickBooks states, Gmail auth and Slack write.
- `reference/v2_sources.md` holds the mapping for added data sources, such as Shopify and the ledgers.

Shopify, mapped in the last of these files, contributes orders, revenue and fulfillment status. Its inclusion is meant to let a commerce business see its actual day in the pulse.

Having a mapping for a tool does not make that tool mandatory. The skill builds each pulse from the connectors the owner actually has linked and degrades gracefully when some are absent. With one connector the result is a partial pulse, and with the full stack it is the full picture.